**Q: Suppose a teammate clones our repo and forgets to export a variable that `.mcp.json` refers to. Does Claude Code tell them?**

Usually, yes. When an MCP server entry references an environment variable that is unset and has no default, `claude mcp list` prints a missing-variable warning for that server. Your teammate can set the variable, or you can write the reference with a fallback, as in `${VAR:-default}`, so the server starts with the intended value.

The warning does not cover one case. Some credential variables, such as `ANTHROPIC_API_KEY` or `NPM_TOKEN`, read as empty when they appear in a remote server's `url` or `headers`, and Claude Code gives no warning for those.